**Verifying PRs and pipeline status before a deploy**

Confirming that the pipeline is green before deploying, with build and test status checked automatically, is something Claude is directed to do when a CI/CD tool is connected. Pulling the release diff and its list of changes, and confirming that every pull request is approved and merged, is directed when source control is connected. Both sets of instructions are conditional on the matching connector and appear under "If Connectors Available" in `/deploy-checklist`, a skill of the Engineering plugin in Anthropic's knowledge-work-plugins repository.